A QA analyst built a Claude Code slash command that checks one file, and colleagues regularly forget to say which file. He wants the mistake to produce a message that shows them how to fix it.

The "helpful error messages" template in the documentation-patterns reference of the plugin-dev plugin's command-development skill (Anthropic's claude-plugins-official GitHub repository) covers a missing required argument. It tests `[ -z "$1" ]`, which catches an empty first argument. The message then names the missing argument, shows the USAGE line and an EXAMPLE invocation, tells the user to try again and exits:

```markdown
if [ -z "$1" ]; then
  ❌ ERROR: Missing required argument

  The 'file-path' argument is required.

  USAGE:
    /validate [file-path]

  EXAMPLE:
    /validate src/app.js

  Try again with a file path.

  Exit.
fi
```

With the syntax and a working call in front of them, colleagues can retype the command correctly. The command continues only if validation passes.